# How to set tool-by-tool connector access for a custom role (Claude Enterprise)

Connector permissions decide which connected apps and services, such as Slack, Google Drive, or Jira, and which of their tools a custom role can use. They're distinct from capabilities, which concern Claude's built-in features. Custom roles are available on Enterprise plans.

1. As an Owner, a Primary Owner, or a member with Identity & Access set to "Can manage," go to Organization settings > Roles and open the role.
2. Select the Connectors tab, found next to Capabilities and Permissions.
3. Pick a scope: all connectors, one connector, or one tool. To treat a connector's tools differently from each other, set that connector to Custom.
4. Assign "Always allow," "Always ask," or "Blocked."
5. Confirm that the intended members have their role set to "Custom" and are in a group assigned to the role. Connector permissions apply to nobody else.

**Before choosing "Always ask," check how the team works.**

Members keep access to the tool, confirm every call, and lose the "Always allow" option in their personal approval menu for it. Two situations differ:

- *Claude Code in Claude Desktop, running locally or over SSH.* The role's setting adds no confirmation. Claude Code's own permission mode and saved rules decide, so the tool can run unprompted, unless the organization-wide tool policy (under Organization settings > Connectors) is also "Always ask."
- *Scheduled tasks.* A task in the cloud may wait for approval or finish without the affected tools. Tasks scheduled on a member's computer behave likewise once Claude Desktop is up to date, apart from Claude Code routines.